Strict tools are an exception to the piece-by-piece delivery of fine-grained tool streaming, the Claude API feature that sends tool input unbuffered. A strict tool's input may come in larger parts, or in one go at the end of the call. Setting `eager_input_streaming` to `true` on the tool does not rule this out, so a client should not count on steady small fragments from a strict tool.